**Setting a token budget for a Claude task in Java**

*I heard you can give Claude a token budget for a task. I've been hunting through `com.anthropic.models.messages` and found nothing. Where does it go?*

You are searching the non-beta package, and task budgets are a beta feature in the Claude API Java SDK. Build the request with `MessageCreateParams` from `com.anthropic.models.beta.messages` and send it through `client.beta().messages()`.

The budget is nested inside the output configuration. A `BetaTokenTaskBudget` goes into a `BetaOutputConfig` through `.taskBudget`, and that configuration goes onto the request through `.outputConfig`:

```java
.outputConfig(BetaOutputConfig.builder().taskBudget(BetaTokenTaskBudget.builder()...))
```

The dots stand for the remaining builder calls, which you fill in.